# Citations in the Claude API

Citations is a Claude API feature for answering questions from documents that you supply in a request. With it turned on, Claude points to specific parts of those documents, so a user can see exactly where each piece of information in the answer came from.

## The problem it addresses

Suppose an application sends Claude a PDF about Earth and a user asks how the atmosphere formed. The reply may be detailed and correct, yet the user might assume that it came from training data. Nothing in a plain answer reveals that a particular document was consulted, and the user has no way to check the statements. Citations close this transparency gap by leaving a clear trail from the response back to the supplied material.

## What the response contains

Enabling citations changes the form of the response. In place of simple text, the application receives structured data in which each claim comes with citation information. For a PDF, one citation has five fields: `cited_text`, `document_index`, `document_title`, `start_page_number` and `end_page_number`. Together they give the supporting passage, the document it belongs to and its location in that document.

## Where the feature is most valuable

Four situations stand out. Users may need to check information for accuracy. The documents may be authoritative ones that users should be able to consult. Openness about where information comes from may be critical to the application. Finally, users may want to read the wider context around a particular fact.